**Q: I cover a sector and most of my week is morning notes, watching catalysts and hunting for new names. What does Claude for Financial Services have for that routine?**

The equity-research plugin in Anthropic's Claude for Financial Services repository has five skills that fit, each triggered by a slash command:

- `/morning-note` calls morning-note for morning meeting notes and trade ideas.
- `/catalysts` calls catalyst-calendar to track upcoming catalysts across coverage.
- `/screen` calls idea-generation for stock screening and idea sourcing.
- `/thesis` calls thesis-tracker to maintain and update investment theses.
- `/sector` calls sector-overview for industry landscape and thematic reports.

Treat the results as drafts for a qualified professional to review, since the repository says its agents do not make investment recommendations.